**Versions 0.109.0 and 0.113.0: Managed Agents streaming and control features**

Version 0.109.0 of the Anthropic TypeScript SDK (2026-06-30) brought these Claude Managed Agents features:

- event delta streaming
- agent overrides
- reverse pagination
- vault credential injection scoping
- agent and deployment webhook events

Version 0.113.0 (2026-07-22) followed with three more for Managed Agents: model effort, initial session events and threads delta streaming.